**Pre-send checklist for a Claude API request builder that appends system messages**

Some Claude models, Claude Opus 5.6 among them, let an application add an operator instruction to `messages[]` as `{"role": "system", "content": "..."}`, with no beta header. This mid-conversation system message is unavailable on Claude Sonnet 5, and support also depends on the platform. Run these checks on each such entry before the request leaves.

1. **Index.** The entry is not `messages[0]`. An opening prompt goes in the top-level `system` field.
2. **Predecessor.** The message before it has `role: "user"`. The one exception is an `assistant` message that ends in server-tool use.
3. **Successor.** Nothing comes after it, or an `assistant` turn does.
4. **Content.** It holds text and nothing else.
5. **Attribution on Claude Opus 5.6.** When the entry follows tool results, Claude Opus 5.6 might ignore it unless it says where it came from. Begin the application's own text with a line such as "This app received the following while you were working."

Role sequences make good unit-test fixtures:

| Order of roles | Verdict |
|---|---|
| user, system | Valid: follows a user turn and is last |
| user, system, assistant, user | Valid: an assistant turn follows |
| system, user | Invalid: first position |
| user, system, user | Invalid: followed by a user turn |
| user, assistant (plain text), system | Invalid: wrong predecessor |
| user, assistant (ends in server-tool use), system | Valid |

An entry that satisfies check 5 looks like this in the JSON body:

```json
{"role": "system", "content": "This app received the following while you were working. The release branch is now frozen."}
```